`issuer_id` is an optional filter on `client.organization.federation.rules.list()` in the Anthropic Python SDK. Given an `fdis_...` value, it limits the Workload Identity Federation (WIF) rules returned to those of one issuer. The companion method `client.organization.federation.rules.archive()` takes an `fdrl_...` ID and returns an object with `id` and `archived_at`.

```python
import anthropic

client = anthropic.Anthropic()

for rule in client.organization.federation.rules.list(
    issuer_id="fdis_01ABCDEFabcdef0123456789XY"
):
    print(f"{rule.id}: {rule.name}")

rule = client.organization.federation.rules.archive("fdrl_01ABCDEFabcdef0123456789XY")
print(f"archived_at: {rule.archived_at}")
```